No public conversion exists between a stable request type and its beta copy in Anthropic's Rust SDK. For the conversions that the `anthropic` crate does offer, the name shows what happens. One that cannot fail is a `From`, and it keeps everything unless its documentation lists what is dropped. One that checks its input is a `TryFrom`. Skipping that check is meant to be visible in the calling code, and the function that does so is `from_raw`.